**Can I just change the lifecycle rules on the Case bucket?**

*I've managed S3 for years and normally tweak lifecycle rules by hand. It's our bucket, so I plan to add an expiry rule and drop one that I don't like. Any catch with Enterprise Frontier Safeguards?*

There is one: don't edit those rules directly. The Case bucket, where Anthropic writes Safety Cases and Transcripts for Enterprise Frontier Safeguards (beta), is checked against its required lifecycle rules. Both of your planned edits would break it. A bucket that is missing a required rule, or that has an added expiry rule, fails **Test setup** or a later check.

If the goal is keeping Safety Cases, Safety Notices or responses longer than 2,555 days, set `ReviewExpiryDays` (CloudFormation) or `review_expiry_days` (Terraform) when you deploy the setup file.